Files ending in `.rs` are covered in Claude Code by a plugin that supplies a Rust language server for code intelligence and analysis. That plugin is rust-analyzer-lsp, which Anthropic keeps in the `plugins` folder of its GitHub repository anthropics/claude-plugins-official. `.rs` is the single file extension that its README gives as supported.